**Showing the installed library version without copying it by hand**

Arjun maintains a diagnostics screen for a warehouse scheduling tool. It lists the versions of key libraries, and for the Claude library he has been typing the number into a constant. The number went stale twice because someone upgraded without editing it.

His tool uses the Anthropic Foundry SDK for TypeScript, and a release on 2026-12-09 addressed this kind of need. Version 1.2.0 added support for importing `package.json` from each package. A `package.json` file is the manifest of a JavaScript or TypeScript package and holds metadata such as its version.

Arjun is on 1.1.0, from 2026-10-22, which predates that support. He upgrades to at least 1.2.0, imports the Foundry SDK's `package.json`, reads the version from it for the diagnostics screen, and deletes the hand-maintained constant.